Promptable traffic has no place under a shared user profile, which is a single profile covering multiple end customers. The rule applies to businesses that offer Enterprise Frontier Safeguards (EFS) to their own customers. It holds even when one product includes both a promptable offering and a non-promptable offering. The promptable offering uses one user profile per end customer instead, or two for an end customer that serves Claude to its own customers.